**Null hash on a file import event. Causes?**

There are three. On a `claude_file_imported` activity in the Compliance API feed (`GET /v1/compliance/activities`), which records Claude downloading a file or part of one from a connector, `file_sha256` is null if the file was downloaded in parts, if the download didn't finish, or if the organization has a customer-managed key. When a value is present, it is the SHA-256 digest of the file's contents in lowercase hex. A null on its own doesn't tell you which cause applied, so it isn't necessarily a failed download. For an organization with a customer-managed key, expect the field to be null on these activities.